**Why emptying a folder with a glob is refused in Claude Code's PowerShell tool**

Claude tries to clear a folder from PowerShell with a target such as `build/*`, `build\*`, `$dir/*` or a lone `*`, and the command is rejected with no prompt. Auto mode does not help, since the classifier model that normally reviews actions there never receives the command. No other permission mode allows it either, `bypassPermissions` included. The trailing `/*` or `\*`, or the bare asterisk, is what triggers the refusal, even when the folder part is a shell variable. Claude Code handles this as the wildcards case of its `Remove-Item` check.